**Is the customization actually running?**

Kwame, a QA engineer, asked Claude to build a counter for his Claude Code session. The turn ended and he isn't sure anything changed. He considered searching his home directory for files, but finding files wouldn't tell him whether Claude Code picked them up.

The counter is a mod, a Claude Code plugin whose functions Claude Code calls when events happen (v2.1.287 or later). Because a mod is a plugin, the place to check is the plugin interface. Kwame runs this at the Claude Code prompt:

```text
/plugin
```

He then presses Tab until the **Installed** tab is selected. A mod that loaded is listed there. The same tab lets him turn the mod off, which is useful if the counter distracts him during a test run.